Where does the request go, and where does the iteration setting go, when Go code starts a streamed tool run with Claude? Both travel in one struct, while the tools travel separately as a `[]anthropic.BetaTool` slice. The struct is `anthropic.BetaToolRunnerParams`, with the request in its `BetaMessageNewParams` field and a number such as 5 in `MaxIterations`.

```go
runnerParams := anthropic.BetaToolRunnerParams{BetaMessageNewParams: params, MaxIterations: 5}
runner := client.Beta.Messages.NewToolRunnerStreaming(tools, runnerParams)
```

The slice and the struct are the two arguments of `client.Beta.Messages.NewToolRunnerStreaming`, a beta method of the Claude API Go SDK.